The Surveys table in Claude's Analytics section lists every survey by status, which is Live, Scheduled, or Closed. Each entry also shows the survey's audience, its window (the period between start and end date), its response count, and its response rate. Opening a survey from there shows its results. Surveys are short in-product questions from admins to users, available in beta for Enterprise plans.